An administrator of SSH hosts checking which components the Claude Desktop builds of 2026-12-29 carried would find Claude Code 2.1.358, SSH helper b1ed95ffed62b0c8bc4407649cafdd5df48a5df8, launcher contract 1 for sessions and launcher contract 2 for plugin commands. Two builds from that day shared these values: v20.10192.0 and its update, v20.10192.1. The update pointed back to the earlier build, so the notes written for 20.10192.0 described both.